A developer at an insurance broker wrote a paging helper for the member list of the company's Claude Enterprise organization. It tracks item IDs and works well. When she reuses it to export teams and their permission sets, it cannot get past the first batch.

The Admin API has two paging styles. Member and invite lists page by ID, using `before_id` or `after_id`. Group lists and custom-role lists, such as `GET /v1/organizations/rbac_groups` and `GET /v1/organizations/rbac_roles`, use an opaque cursor. That is a value the client hands back exactly as received.

Her second helper follows three steps:

1. Request the list and read `next_page` from the response.
2. Send that value, unchanged, as the `page` parameter on the following request.
3. Stop once `next_page` is `null`.

She should not edit the cursor or substitute a group ID for it.